The "Attention" section of the `/legal-hold --status` report, in the litigation-legal plugin of Anthropic's claude-for-legal repository, lists four categories of matter: refreshes that are overdue because `next_refresh` is earlier than today, refreshes due within 30 days, active matters with no hold issued (high and critical risk first), and closed matters whose hold is still active, where release should be considered.

```markdown
## ⚠️ Attention

- **Refresh overdue:** [list slugs where next_refresh < today]
- **Refresh due within 30 days:** [list]
- **Matters active without hold issued:** [list — high/critical risk first]
- **Matters closed with hold still active:** [list — consider release]
```